Nadia has eleven editor tabs open. She is a freelance developer building a client prototype on top of the `anthropics/agent-sdk-workshop` repository, and each time she forgets how the workshop wrote something, she digs back through earlier exercises to find an example. She has even started a personal notes file of snippets.

The repository already includes a reference card for this purpose: `docs/CHEATSHEET.md`, which lists every SDK pattern on one page. From inside the `extend/` directory, where the recipes for adding your own components live, its relative path is `../docs/CHEATSHEET.md`. It is meant to be kept open while you work. That suits Nadia's project, because the `extend/` recipes add no new concepts and apply patterns from the guided demo and breakouts. She closes the old tabs and keeps two: her current recipe and the cheat sheet.